`applies_to_all_workspaces`, `workspace_id` and `workspace_ids` are the three fields that report workspace enablement on a federation rule, the authorization rule binding an external OIDC identity to Anthropic. In the object returned by the Claude API's beta Update Federation Rule endpoint, the first is a boolean, the second a single string and the third an array of strings. A true boolean covers every workspace in the organization, including ones created later. The endpoint accepts an `org:admin` OAuth access token but not an Admin API key.

```json
{
  "applies_to_all_workspaces": true,
  "workspace_id": "workspace_id",
  "workspace_ids": [
    "string"
  ]
}
```